# Where Claude Code reports permission rule problems

Claude Code sends its warnings about faulty permission rules to different places depending on how the session runs. Two of those warnings follow a similar pattern: the one for an unrecognized tool name in a deny or ask rule, and the one for a path rule on `Write`, `NotebookEdit`, `MultiEdit`, or `Glob`, which file permission checks never consult.

**In an interactive session,** read the rows below the startup banner. A deny or ask path rule on one of those four tools appears like this:

```text
⚠ Deny rule Write(docs/**) never matches · use Edit(docs/**)
```

An allow rule of the same shape gets no row. The full text of the path-rule warning goes to the debug log, which is therefore the place to look for allow rules.

**In non-interactive mode (`-p`) with text output,** read stderr, where the longer form is printed:

```text
Permission deny rule "Bsh" matches no known tool — check for typos.
```

**In a background session, or with `--output-format json` or `stream-json`,** stderr carries neither warning. Both go to the debug log so that machine-read output stays clean. Add `--debug` and open `~/.claude/debug/<session-id>.txt`.

**On a version before v2.1.305,** interactive sessions printed the full "matches no known tool" and "is not matched by file permission checks" warnings on stderr and showed no row.

**For a rule with broken syntax,** look elsewhere. A malformed rule is skipped and listed in the invalid-settings dialog at the start of an interactive session and in `claude doctor` output, with a message beginning like `Invalid permission rule "Bash(ls) x" was skipped: Malformed Tool(content) rule`. Rewriting it in the listed settings file as `Bash(ls *)` resolves that example.